When a freight-invoice reconciliation agent's sandbox boots, the back end copies in whichever stored token it has, even one with ten seconds to live. The developer wants to know how fresh a token must be and when the agent will notice a replacement.

The token is a customer's OAuth access token from Linked billing (Claude Platform OAuth, beta), kept in the sandbox's credentials file next to its `expires_at` time. Any token written there needs more than 30 seconds remaining before `expires_at`, so the ten-second token should be refreshed first. As expiry nears, the Anthropic SDK rereads the file: within the final 2 minutes before `expires_at`, except in Java, where the window is the final 30 seconds.